# Rewriting one module with `modernize-transform`

The Code Modernization plugin, published in Anthropic's claude-plugins-official GitHub repository, includes a command called `modernize-transform`. It rewrites a single legacy module in a target stack and backs the rewrite with tests that prove the new code behaves the same as the old. The command treats this work as one vertical slice of the strangler fig, the pattern in which an old system is replaced piece by piece. Its arguments are `<system> [module] [target-stack]`, and its output goes to `modernized/$system/$module/`.

A person's approval comes before any code. The command has Claude present a plan, in plan mode if that is available, and write nothing until the user explicitly approves. The plan names the source files in scope, the target structure, the rules and behaviors to be implemented, the way equivalence will be proved, and any ambiguity that needs a human decision.

Tests come next. In Step 1 the test-engineer subagent writes characterization tests, which capture each observable behavior of the legacy module as a concrete input and an expected output derived from the legacy logic. They are saved in `modernized/$system/$module/src/test/` and they define "done". Claude is told to show the user the test file and get a yes before continuing.

Step 2 then produces the implementation in `modernized/$system/$module/src/main/`. The instruction is to write what a senior engineer in the target stack would write from the specification, not from the legacy structure. The result includes the domain model, service logic, API surface and configuration, and a short comment links each class to the rule IDs it implements.